**Where effort pays off most in a custom tool definition**

With limited time to polish the custom tools of a Claude Managed Agents (beta) agent, spend it on giving Claude context. An agent on a supported model like `claude-sonnet-5-6` judges when and how to call your application-run tools more accurately the more it knows about them. A single short phrase falls below the target of three to four sentences per tool, and complex tools deserve longer text. This context goes in the tool's `description`, by far the most important factor in its performance.